**Getting new app versions ahead of the team**

Omar writes internal training material for his company's developers and wants to see new Claude Desktop versions early. His current method is asking around to learn who has already received a newer build.

Claude Desktop has a **Release channel** setting for this, available on v4.29.0 or later. Setting it to **Latest** instead of **Stable** delivers new versions sooner.

Omar first confirms in **About Claude** that his app is v4.29.0 or later, and updates it if it's older. He then goes to **Settings > This computer > System** and sets **Release channel** to **Latest**. If his Settings menu doesn't list **This computer**, he finds the same setting under **Settings > Desktop app**.